To connect a github.com repository where you have admin access to Claude Code's workflow integration, you first need the GitHub CLI installed and signed in; `gh auth login` in your shell handles the sign-in. Next, run `claude` from inside that repository. A message about missing GitHub CLI permissions may appear once setup begins, and the fix is to execute the command shown and begin over. The slash command that launches this quick setup of the Claude Code GitHub Action, typed at the Claude Code prompt, is `/install-github-app`.